Owen, a former accountant now in law school, left his casebook at home. He types only a case name into his study tool and wants to know how far he can trust what comes back.

The `/case-brief` skill in the law-student plugin, in Anthropic's claude-for-legal repository, tells Claude not to brief from memory without flagging. When Claude has only a case name and works from what it thinks it knows, every line it is unsure about must carry an `[UNCERTAIN]` or `[VERIFY]` tag. The skill also will not write a full brief from a case name alone.

The skill's reasoning is that wrong holdings, rules or reasoning turn an outline into "a false map." Owen is therefore warned not to put a brief in his outline unless he has confirmed it against the actual case. Pasting the case text instead lets Claude extract the court's own language.